The text editor tool puts Claude in direct contact with text files. Anthropic defines the tool's schema, so a developer supplies it in a Messages API request under the name `str_replace_based_edit_tool`. With it, Claude can view a file and modify it, which helps with debugging, fixing and improving code or other text documents. The result is hands-on assistance: files get changed, where a plain reply would only describe a change. The commands that Claude requests are run by the developer's own code, because the tool is client-side.